An event planner asks Claude for wedding venues near a lake, using a tool that Sofia built. The tool returns six venues stacked in one tall column, so comparing the first with the fifth means moving far up and down the chat. Sofia wants the options next to one another.

An inline carousel does this. It is a display mode for MCP Apps, the interactive interfaces that appear within Claude's conversational flow. The carousel places items side by side for browsing, and users swipe or scroll horizontally to explore them. It suits product listings or search results, location or venue options, media galleries, and any set of comparable items. Six venues also fall within the 3-8 items that Anthropic's guidelines set for a carousel, so Sofia can give each venue its own card in a single row.